**After restarting our self-hosted Claude Managed Agents servers with SMTP configured, what should I grep the logs for?**

Search the startup log for this text:

```text
risk detection digest email: on
```

Finding it confirms that the servers use your email settings. This check answers a different question from `cma-server check-mail`, the command that sends a test email and reports whether the SMTP server accepted it. Do both: send a test email to each recipient, and look for the line in the startup log. After that, turn on risk detection for your agents.